**Q: A colleague and I both use Darwinbox through Claude. I assumed everyone who adds it gets an identical set of tools. Is that so?**

Not necessarily. The Claude marketplace listing for Darwinbox's MCP server says the available tools depend on two things your organization has enabled for you: the Darwinbox modules and the tool visibility configuration. A tool that appears in the listing's tool list may therefore be missing for you if its module or its visibility hasn't been enabled for you. Separately, every action runs under the signed-in user's existing Darwinbox role permissions, which limits what each person can see and change with the tools they do have.